An operations analyst handed Claude a long job of sorting supplier invoices. A friend at another company said Claude wrote to her partway through such jobs, yet the analyst heard nothing until the end. Both companies run Claude Desktop as third-party (3P) deployments.

The friend was seeing messages from Claude in the middle of a Cowork task. Claude Desktop v7.37095.0 (2026-11-24) added them for third-party deployments, on supported models only. In that release, Claude didn't send these messages where the `otlpContentCapture` setting included `userPrompts`, `assistantResponses` or `toolDetails`.

On v7.37095.0 the analyst had two things to check: whether her model was a supported one, and whether her administrator had listed any of those three values. A later release changed this, so that Claude can send messages during a task where `otlpContentCapture` lists them.